**`manifest.json` in a Claude Code release**

`manifest.json` is published with each Claude Code release and contains SHA256 checksums for every platform binary. Anthropic signs the manifest with a GPG key, so verifying that one signature transitively verifies every binary the manifest lists. Signatures are available for releases from `2.1.89` onward. Releases before `2.1.89` publish their checksums in `manifest.json` but come without a detached signature.